**Scenario and sensitivity analysis in Claude for Excel**

Claude for Excel can build scenarios and sensitivities inside a credit spread. One example is a covenant cushion view at +/- 5% revenue and +/- 100bp (basis points) on a lease assumption. Another is a downside case, requested with a prompt like this:

```
build me a downside scenario in a new tab — revenue down 10%, gross margin down 200bp, hold opex flat. show me where covenants break
```

The downside case is best built once the user has signed off on the base case.